**Q: My users keep uploading reports as PDFs. Can Claude take those as input, or is that format off the table?**

PDFs are a supported input on Claude Platform. The feature is called PDF Support, and it comes with defined handling capabilities and with limits, so confirm that your users' reports fit within them before you accept arbitrary uploads. The capabilities, the limits and worked examples are published at `https://platform.claude.com/docs/en/build-with-claude/pdf-support.md`. Docs URLs on platform.claude.com that end in `.md` return Markdown, so you can read the current page from a terminal:

```
curl https://platform.claude.com/docs/en/build-with-claude/pdf-support.md
```